**Worked example: the first two stops on the Zoom Video SDK Windows learning path**

A developer wants raw frames from a remote user's video in a Windows app. The samples guide in the Zoom plugin's Video SDK Windows skill recommends studying VSDK_SkeletonDemo, VSDK_getRawVideo, VSDK_getRawAudio, VSDK_sendRawVideo and VSDK_sendRawAudio, in that order. This goal needs the first two.

From VSDK_SkeletonDemo she takes the start-up sequence. The SDK is created and initialized with the Zoom domain, a delegate that receives callbacks is registered, and only then is the session joined. Here `ctx` is a `ZoomVideoSDKSessionContext` that she has already filled in.

```cpp
IZoomVideoSDK* sdk = CreateZoomVideoSDKObj();
ZoomVideoSDKInitParams params;
params.domain = L"https://zoom.us";
sdk->initialize(params);
sdk->addListener(myDelegate);
sdk->joinSession(ctx);
```

The same sample supplies the Windows message loop, which the guide marks CRITICAL. While the app runs, each pass empties the message queue, translating and dispatching every message, and then sleeps.

```cpp
while (running) {
    MSG msg;
    while (PeekMessage(&msg, NULL, 0, 0, PM_REMOVE)) {
        TranslateMessage(&msg);
        DispatchMessage(&msg);
    }
    Sleep(10);
}
```

From VSDK_getRawVideo she takes the subscription. She asks the user object for its video pipe and subscribes at 720P, passing `videoCapture`, an object that implements `IZoomVideoSDKRawDataPipeDelegate`.

```cpp
IZoomVideoSDKRawDataPipe* pipe = user->GetVideoPipe();
pipe->subscribe(ZoomVideoSDKResolution_720P, videoCapture);
```

The remaining stops on the path are audio capture, then video injection, then audio injection.